Path, trigger type, sub-template, and output-attribute checks appear together in the description of one skill in the TDengine IDMP Plugin for Claude. That skill prepares the flows used to create an analysis, and it also serves for finding analyses by listing or searching, for reading them, and for resuming them. The plugin packages it as `idmp-analysis`.